**I'm curious where the idea for Steno's Transcript Genius came from. Was it something lawyers were asking for?**

By the account of Steno co-founder Greg Hong, it answered a complaint that attorneys raised often. In Anthropic's case study, Hong says that when Steno asked attorneys what other technology it could build for a better litigation experience, "they frequently mentioned the time-consuming and tedious nature of reading and analyzing transcripts." He adds: "When we saw what Claude could do, building Transcript Genius was a no-brainer." Transcript Genius is Steno's AI-powered transcript analysis platform, and the model Steno chose to drive it was Claude 3 Opus.